A partner at an advisory firm is deciding whether to let staff run an estate review tool that reads from the firm's custodian. Her question is whether it could change whose name is on an account or who inherits it. The estate-and-tax-brief skill in Anthropic's Claude for Financial Advisors plugin lists "No account writes" as out of scope, telling Claude never to retitle an account or change a beneficiary designation.

The skill reads titling and beneficiaries to compare them with the estate plan and flag mismatches. Any fix happens through the advisor's normal custodian or CRM workflow. The only write the skill performs is creating follow-up tasks in the CRM, in Step 8, and those are created only after the advisor has seen the drafted list and approved all, some, or edited versions of it.